One-on-one human help is the route the National Domestic Workers Alliance (NDWA) offers a worker whose chat with its AI tool reaches a point in a high-stakes situation. The tool can supply a referral inside the conversation and also direct the person to NDWA's worker experience team, which is fully staffed, and those referrals are how NDWA goes on to connect with the individual. This account comes from senior director of product Laura Liibbe, describing Ask Aya, the support tool for domestic workers that NDWA built on Claude.